A concert-ticketing startup wants to check only what changed between two branches of its plugin repository, so its script sends `main..release` as the thing to test. The request is refused outright.

In the Claude Enterprise Plugins API, `validate_repository` reads one point in a public GitHub repository, and its optional `ref` is a branch name or a full 40-character commit SHA. A `400` comes back when `ref` is empty, runs past 255 characters, contains `..`, or holds anything other than ASCII letters, digits, `.`, `_`, `-`, `+`, and `/`. Sending `release` alone fixes the script.

A typo behaves differently. If the script sends `relase`, which is well-formed but matches no branch, the HTTP request succeeds. The report then carries `valid: false`, and `manifest_error` says the branch was not found, so the script must inspect the report as well as the status.